**I track background jobs in one list. Doesn't the Claude API remember the rest for async tools?**

It doesn't. With async tools on the Messages API (slow calls answered as `running`, finished later), the API never reports which calls are running. Anthropic's Python loop keeps three dicts, each keyed by `tool_use` id:

```python
last_results: dict[str, ToolResultBlockParam] = {}
running: dict[str, futures.Future[str]] = {}
packages: dict[str, str] = {}
```

`running` holds the futures of calls whose final result isn't in `messages` yet. `packages` records what identifies each running call's work, here the package under test, so that a result can name it if the call fails or you stop it. `last_results` holds the results in the last message for as long as no response from Claude follows that message.